Repository skipping on a Claude Code self-hosted runner has limits. A runner with no `checkout` hook can skip a read-only repository after certain refusals, such as not found, failed authentication, or `access denied by the git proxy`. The session start still fails on a network failure, a timeout, or any other HTTP `403`. It also fails on a refusal for a repository the session pushes results to, and when skipping would leave no repository at all. Self-hosted environments are in public beta on Team and Enterprise plans.